**Q: I assumed everything typed into Claude ends up training future models. Is that true if our firm buys a business plan?**

Not by default. Anthropic's commercial terms cover customer content from the Claude Team and Enterprise plans, the Claude Platform, and the API, and under those terms that content is by default not used to train Anthropic's models. A contract uploaded through a Team plan account and a draft sent through the API both fall under this default.

The commitment is tied to the commercial terms, so confirm that your organization is on them. Training is also a separate matter from retention: how long Anthropic stores data depends on other settings, such as the organization-wide retention period available on the Enterprise plan.